**The `cookbook-audit` skill**

`cookbook-audit` is a skill shipped in the public `anthropics/claude-cookbooks` GitHub repository for auditing Anthropic Cookbook notebooks against a rubric. The scoring rubric is in `style_guide.md`, and the skill includes a script named `validate_notebook.py`. Mounting that repository in a Claude Managed Agents session (beta `managed-agents-2026-04-01`) supplies a skill with instructions, a reference file and a runnable script in one step. The session needs an Anthropic-hosted `anthropic_cloud` environment for the skill to be discovered.